**The `Co-Authored-By: Claude Code` commit trailer**

`Co-Authored-By: Claude Code` became the default commit trailer in one situation with Claude Code 2.1.251 (August 28, 2026): when the active model is not a recognized Claude model.

```
Co-Authored-By: Claude Code
```

A typical case is a third-party model reached through a custom `ANTHROPIC_BASE_URL`. The change was to the default trailer and was tied to that condition about the active model.